# Questions and answers: reading a Claude Code self-hosted runner's log

A self-hosted runner executes Claude Code cloud sessions in your network; self-hosted environments are in public beta on Team and Enterprise plans. The SSE answers below concern the streaming response that carries a session's messages, on runners at v2.1.287 or later with the default `--log-level info`.

**What does `RegisterRunner auth failed` mean?**
The runner prints it when the environment secret was revoked or mistyped.

**I see `SSE connect failed (HTTP` and a status code. Where do I look?**
Go to your proxy's own log. If the proxy itself answered the request, let the request pass.

**And when different text follows `SSE connect failed (`?**
That text is the error, so trace the same connection in the proxy's log. The exception is `no response in 30s`, which means checking that the proxy forwards the request, streams the response through, and holds the connection.

**Is `SSE stream ended by server` a fault?**
Once is normal. Many times means the proxy's time limit for long-lived responses needs checking.

**Does `SSE reconnected after` show recovery?**
It doesn't show that anything reached the session. Look after it for another SSE line.

**How do I find my session's `auto mode server check` lines?**
Replace `session_` with `cse_` in the ID from the claude.ai/code URL. On v2.1.341 or later (runner and session), the session reports receiving auto mode's server-side classifier review if each line ends in `on`, though any release can reword it:

```text
[runner:session] <session-id> auto mode server check, as the session reports it: on
```

**Why does a Claude Tag session show `off reason=anthropic` or `off reason=set_by_server`?**
Those sessions can go without the review when Anthropic hasn't turned it on for them.